**Quick check on the Zoom Rivet two-client example: Team Chat is started before the chatbot, and both after the commands are registered?**

Correct on both points. In the multi-client example from the Zoom plugin's rivet-sdk skill, an async function first constructs the `ChatbotClient` and the `TeamChatClient`, then registers the `help` and `channels` slash-command handlers, and only at the end starts the clients. The Team Chat client's `start()` is awaited first, followed by the chatbot client's. These are the final statements inside the async function:

```javascript
await teamchatClient.start();
await chatbotClient.start();
```